Permissions in Claude in Chrome are what Anthropic calls the first line of defense against prompt injection, the hiding of malicious instructions in web content. As described in August 2025, site-level permissions let users grant or revoke Claude's access to specific websites at any time in Settings. Action confirmations mean Claude asks before high-risk actions like publishing, purchasing or sharing personal data. Certain safeguards for highly sensitive actions remain even when users opt into the experimental "autonomous mode."